Handling ACL rules on a Zoom calendar draws on five scopes, each available plain or with `:admin` added. A new rule is created under `calendar:write:acl`, changed under `calendar:update:acl`, fetched under `calendar:read:acl` and removed under `calendar:delete:acl`. Listing all the rules of a given calendar uses `calendar:read:list_acl` or `calendar:read:list_acl:admin`. These belong to the `acl` table under Zoom Calendar in `granular-scopes.md`, the OAuth reference of the Zoom plugin in Anthropic's knowledge-work-plugins repository.